**When small review remarks stop appearing**

A release engineer runs Claude Code reviews non-interactively with `claude -p`, using Opus 5.5. After an update, the reports look shorter, and the minor remarks that his team used for cleanup days are missing.

The shorter output is intended. Claude Code 2.1.352 (December 17, 2026) changed `/code-review` in `claude -p` and in VS Code so that it looks for missed bugs and hides minor findings. The change applied to Opus 5.5 and Fable when they run below max effort.

The hidden findings can still be displayed: `--include-nits` or `--include-pre-existing` shows them. Before a cleanup day, he runs the review with one of these flags:

```
/code-review --include-nits
/code-review --include-pre-existing
```